A team is moving its real-estate listing writer from the Claude API to Claude in Microsoft Foundry. The old code asked for quicker output with a request field, and the team wonders how to carry that over.

That field was `speed: "fast"`, which turns on fast mode: the same model at up to 2.5x higher output tokens per second, at premium pricing. On Microsoft Foundry the deployment sets the speed, and fast mode has separate model IDs that end in `-fast`:

| Model | Fast mode model ID |
| --- | --- |
| Claude Fable 5.2 | `claude-fable-5-2-fast` |
| Claude Mythos 5.2 | `claude-mythos-5-2-fast` |
| Claude Opus 5.5 | `claude-opus-5-5-fast` |

If the listing writer uses Claude Opus 5.5, the team sends its requests to a deployment of `claude-opus-5-5-fast`. The `speed` parameter is left out of those requests.